# Why Conditional Access can block Claude's Microsoft 365 connector after a successful sign-in

Claude's Microsoft 365 connector links a work or school account in a Microsoft Entra tenant to Claude. Conditional Access is the set of Entra policies that a tenant applies to sign-ins, and those policies reach further than the sign-in page a member sees.

Once the member signs in to Microsoft in the browser, Claude's servers trade that sign-in for access tokens. Later they trade those tokens for Microsoft 365 access on the member's behalf. In Anthropic's testing, Entra evaluates these server-side requests as coming from Anthropic's outbound IP addresses. Each request identifies the member and carries the device recorded when the member connected, not the device or network in use now. A policy can therefore let the member's own sign-in through and still block the connection a moment later, or days later.

A block takes one of three visible forms:

1. **At connection time.** The user sees "Authorization with the MCP server failed" along with a reference code that begins with `ofid_`. Anthropic's Support team can look that code up. When an `ofid_` code comes from a different connector, it doesn't by itself point to Conditional Access.
2. **During use.** A member who is already connected gets an error when Claude calls a Microsoft 365 tool. The message contains an AADSTS code, a statement that a Conditional Access policy blocked the request, and a Trace ID and Correlation ID that an admin can search for in Entra.
3. **As repeated prompts.** Members have to reconnect Microsoft 365 on a regular cycle, far more often than the normal 90-day expiry. A sign-in frequency policy is the usual cause.